**Q: I get MCP tools, resources and prompts separately. How do they fit together in a real task?**

In the Model Context Protocol (MCP), the prompt sets the plan, resources supply context, and tools do the work, and they can come from different servers. Consider booking a Barcelona trip:

1. The user invokes the "Plan a vacation" prompt, a template from a Travel Server, and fills in its arguments.
2. The AI application reads the selected resources, which are read-only data such as calendar availability and travel history.
3. Guided by the prompt, the model calls tools: `searchFlights`, `searchHotels` and `bookVacation` on the Travel Server, `checkWeather` on a Weather Server, and `createCalendarEvent` and `sendEmail` on a Calendar/Email Server.

The application asks for the user's approval where necessary along the way.